**Can Claude be held to a code format like ABC-1234?**

*Three capitals, a dash, four digits. Possible in a structured outputs schema?*

Yes, with the `pattern` keyword:

```json
{ "type": "string", "pattern": "^[A-Z]{3,3}-\\d{4,4}$" }
```

Every piece of that regex is supported. Claude structured outputs handle full matching (`^...$`) as well as partial matching, groups written `(...)`, the character classes `[]`, `.`, `\d`, `\w` and `\s`, and the quantifiers `*`, `+`, `?` plus simple `{n,m}` cases. Keep the expression short: simple patterns work well, whereas complex ones might result in 400 errors. The same regex support applies to strict tool use, and some rules differ on Claude 5.5 and earlier models.